**Which Claude Code subagents begin without CLAUDE.md**

To keep research fast and inexpensive, Claude Code starts some delegated work with less context: your CLAUDE.md files and the git status snapshot are both absent at startup. The agents launched this way are two built-in subagents, which are specialized assistants running in their own context windows. One is Explore, used for searching a codebase, and the other is Plan, used for designing implementation plans.